A stored API key is not the way to give a CI pipeline access for syncing Claude API resources with the `ant` CLI. Whichever identity the job uses has one hard requirement: it must reach the organization and workspace written in `claude-lock.json`, the lockfile that tracks the managed resources. Credentials pointing at any other organization, or at another workspace, cause `ant apply` to refuse them. The mechanism to use in place of the key is Workload Identity Federation, set up for an identity that matches those lockfile values.